To check whether a local copy of a memory from a Claude API memory store (beta) is stale, a client hashes its UTF-8 bytes with SHA-256 and writes the result as lowercase hex, 64 characters long. Identical content gives the same digest as the server's, since the server does not normalize the text. The field to compare against is `content_sha256`, and the locally computed hash also works as the value for the `content_sha256` precondition on an update.